"Where do I configure the path rewrite?" asked a developer at an elevator-maintenance company. His private fault-log server listens at its root address, and he assumed the link to Claude would map some standard path onto it.

MCP tunnels on Claude Platform, in research preview, do no such mapping. The tunnel's proxy picks the upstream Model Context Protocol (MCP) server by hostname and forwards the request path untouched. The path in the tunneled URL is therefore a property of the server, and the server's own documentation is where to look it up.

A server built on FastMCP's `streamable-http` transport serves at `/mcp`. Other servers might use `/` or a custom path. Because the fault-log server answers at the root, his Messages API `url` is `https://faults.YOUR_TUNNEL_DOMAIN_HERE/`. Had it been a FastMCP `streamable-http` server, the URL would end in `/mcp`.